# How to keep Claude Agent SDK (TypeScript) transcripts in S3

These steps use `S3SessionStore`, a reference adapter that you copy from the Claude Agent SDK for TypeScript's examples. It is not on npm and is not maintained as production code.

**1. Build the store and run a query.** The constructor needs a `bucket`, a `prefix`, and an `S3Client` from `@aws-sdk/client-s3`. The loop walks through the messages that `query()` yields and prints the final answer when a successful result message arrives.

```typescript
import { S3Client } from '@aws-sdk/client-s3'
import { query } from '@anthropic-ai/claude-agent-sdk'
import { S3SessionStore } from './S3SessionStore.js'

const store = new S3SessionStore({
  bucket: 'my-claude-sessions',
  prefix: 'transcripts',
  client: new S3Client({ region: 'us-east-1' }),
})

for await (const message of query({
  prompt: 'Hello!',
  options: { sessionStore: store },
})) {
  if (message.type === 'result' && message.subtype === 'success') {
    console.log(message.result)
  }
}
```

**2. Know what lands in the bucket.** You will find JSONL files named `s3://{bucket}/{prefix}{projectKey}/{sessionId}/part-{epochMs13}-{rand6}.jsonl`. The store's `append()` method creates one such part per call; `load()` rebuilds the transcript by listing, sorting and joining them. Ordering relies on the client's wall clock, so several writers with more than 1s of skew may load out of order. Use NTP or one writer per session.

**3. Try the live tests locally.** A MinIO server stands in for S3, and `minio/mc` creates the bucket.

```bash
docker run -d -p 9000:9000 minio/minio server /data
docker run --rm --network host minio/mc \
  sh -c 'mc alias set local http://localhost:9000 minioadmin minioadmin && mc mb local/test'

cd examples/session-stores/s3
npm install
SESSION_STORE_S3_ENDPOINT=http://localhost:9000 \
SESSION_STORE_S3_BUCKET=test \
SESSION_STORE_S3_ACCESS_KEY=minioadmin \
SESSION_STORE_S3_SECRET_KEY=minioadmin \
  npm run test:live
```